Oskar changed a catch block and two test files in a ticketing backend. He added no comments, docs or types. He asks which reviewers will look at his work if he names none.

The `/pr-review-toolkit:review-pr` command in the PR Review Toolkit plugin chooses among its six review agents based on the changes:

- code-reviewer, the general quality check, is always applicable.
- pr-test-analyzer applies if test files changed.
- comment-analyzer applies if comments or docs were added.
- silent-failure-hunter applies if error handling changed.
- type-design-analyzer applies if types were added or modified.
- code-simplifier comes after the review has passed, to polish and refine.

By these rules, Oskar's change calls for code-reviewer, pr-test-analyzer and silent-failure-hunter. The conditions for comment-analyzer and type-design-analyzer are not met, and code-simplifier waits for a passing review.